# Incident review: Resumable Messages on a message thread

A chat application keeps its conversations on message threads and enables Resumable Messages, a Claude Platform beta (header `resumption-2026-10-08`). Under this feature, a resumption token from the end of a response lets a later request resume an unfinished turn. Three defects surfaced in testing.

**Defect 1: a 400 after a paused response.** The application sent a continue request with empty `messages` and forgot the token. The API answered `resumption_token_required`. The same code is returned for any tokenless request whose `messages` ends in a server tool call, a server tool result, or an incomplete `thinking` block. The fix was to send the token, and to continue without a token only when none is held.

**Defect 2: tokenless recovery used the wrong request type.** When a turn was unfinished and no usable token existed, the application tried every recovery on the existing thread. On a message thread, recovery means sending the full conversation in a new create request. The one exception is a request that only adds a `user` message. The team also added a branch for that exception: if it returns `thread_not_found`, the application sends the full conversation in a new create request.

**Defect 3: repeated and missing text.** The first version displayed every streamed delta, so users saw some output twice. The second version discarded every delta with `replayed: true`, which left its stored blocks incomplete. The working version builds each block from all deltas and hides a replayed delta only when that output has already been displayed.